**Continuing a conversation that is running out of room**

An agent whose conversation is close to the context window limit still needs its key facts, its open questions and the architectural decisions made so far, but it can do without repeated or redundant material. One way forward is to condense the window into a faithful summary that keeps the first group and drops the second, then start again from that summary with as little loss in performance as possible. The Claude API calls this compaction and offers it server-side as a beta feature.